An operations coordinator at a housing group keeps the shared calendar, and she was asked to block out time for the interview step in the group's application to host a Claude Corps fellow. She also had to work out which colleague ought to handle it. For Claude Corps Cohort 2 host organizations, that step is the revised intake interview, which was scheduled to open on October 12 and to be due on October 23. Those two dates set the window she needed to protect. For her second question, the webinar "Claude Corps Cohort 2: How to Become a Host Organization", from Anthropic, CodePath and Social Finance, covers who should complete the interview, what it covers and how to prepare before it opens. The webinar is available on demand.